# Code review: a deployment script in an Agent Skill

**Under review:** `scripts/deploy.py`, bundled in an Agent Skill and meant to be run by an agent. The review is based on this observed run:

```
$ python scripts/deploy.py
Target environment: _
```

**Comment 1: replace the prompt.** The script asks for the environment at the terminal and hangs there. All input should arrive through command-line flags, environment variables or stdin. When `--env` is missing, print an error that guides the caller:

```
Error: --env is required. Options: development, staging, production.
Usage: python scripts/deploy.py --env staging --tag v1.2.3
```

**Comment 2: do not guess at values.** If a caller passes an environment name that could mean more than one thing, reject it with a clear error. The three options form a closed set, and enums or closed sets should be used wherever they are possible.

**Comment 3: make each failure instructive.** Avoid a bare "Error: invalid input," which wastes one of the agent's turns. The agent builds its next attempt from the message, so cover the problem, the expected input and something to try. A format flag offers a good pattern: `Error: --format must be one of: json, csv, table. Received: "xml"`.

**Comment 4: add a preview.** Deploying changes state. For destructive or stateful operations, a `--dry-run` flag lets the agent see what will happen beforehand.

**Comment 5: weigh the risk.** Please consider whether any destructive step should demand an explicit flag such as `--confirm` or `--force`, or some other safeguard that matches its level of risk.